# Code review: a transcript parser for remote session messages

This Python function handles one entry of the `data` array that the Compliance API's "Retrieve remote session messages" endpoint returns.

```python
def summarize(message):
    if not message["content"]:
        return "empty message"
    block = message["content"][0]
    if block["type"] == "control" and block["subtype"] not in (
        "permission_request", "permission_response",
        "remote_tool_call", "remote_tool_result",
    ):
        raise ValueError("bad subtype")
    if block["type"] == "text":
        sender = block["text"].splitlines()[0]
        return sender
```

**Empty is not always empty.** `content_unavailable` separates "content withheld" from "no content". It is true, with `content` empty, when stored content could not be decrypted or exceeded the server's per-event size bound. It is also true on a non-message entry standing in for stored records the endpoint does not return. On a session returned as the user's chat messages, it marks a message whose text is withheld and an entry standing for withheld tool calls.

**Do not raise on a new subtype.** Control blocks, which record events such as permission requests, may gain values in `subtype`, `decided_by`, `scope`, `reason`, `approval_basis`, `caller_permission_mode` and `code`. Keep a block with an unlisted `subtype`, along with any further fields it has.

**The first text line is not the attribution.** It is written for people reading the transcript. Key on `delivery`, which is set on messages the session received outside its own turns and holds only values the server recorded, never ones taken from the text. It is a PollEvent, SessionNotice, QueuedNotification, Unknown or null, and an unrecognized `type` counts as `unknown`. An entry with several events has one text block per event, and `delivery` describes the first event naming a sender.

**Read `delivery` before returning early.** A message withheld for size keeps it. With unreadable content, a `poll_event` has `delivery` null, and other types carry only `type` with every other field null, or may have `delivery` null if stored before 2026-08-17 UTC.